**I remember that Prosper Global got a research design down from around 280 person-hours to about 20 using Claude. Do I have that right?**

Yes, those are the figures in Claude's customer story on Prosper Global, the global humanitarian organization running more than 200 programs across 30+ countries. A research design estimated at roughly 280 person-hours was completed in about 20. The work came from the organization's monitoring, evaluation, and learning (MEL) side. Both numbers are approximate, and the 280 figure is an estimate of the effort the design would have required. The story presents this result as a gain beyond the team behind the Community Accountability Reporting Mechanism (CARM), Prosper Global's community feedback channel.